When every parameter of a method is optional, the Anthropic C# SDK lets the caller leave out the params object, a convenience added on 2025-10-27. Branching on a union's variant with switch and match helpers, casting implicitly with unions, converting implicitly to enums, streaming responses and basic paging through paginated endpoints were introduced at the same time. The release that brought these client features was version 0.1.0.